**Q: New to this. Is there any cloud platform where I can start creating user profiles today without linking accounts or projects first?**

Yes, two: Claude Platform on AWS and Claude Models on Google Cloud (Anthropic managed). On each, you already have an organization on the platform itself, and you create user profiles (the records whose IDs attribute requests to your end customers) right there. No link is required before sending those IDs.

That shortcut has one condition: the profiles must have been created by that same organization. For IDs that came from a different organization, the no-link rule doesn't apply, so read the guidance on requests that return a `400` before you send them.